The developer of a recipe-planning assistant keeps a local index of what its agent remembers about each household. After deleting a household's memory store, she waits for one notification per removed memory, and none ever comes.

That silence is the designed behavior of webhooks in Claude Managed Agents, which is in beta. Individual memories and memory versions emit no webhook events at all. Deleting a store cascades to the memories and memory versions inside it, and the only signal sent is a single `memory_store.deleted` event.

Her handler should clear everything indexed under the store ID in `data.id` when that one event arrives. It should also skip the usual follow-up `GET` request. Webhook events normally carry just a type and an ID, with the object fetched afterward, but a deleted store leaves nothing to fetch, so the event itself is final.